**Q: Claude Code says `the rollout switch was saved off by an earlier session`. So mods are definitely disabled by Anthropic right now and I just have to wait, correct?**

Not necessarily. This wording means Claude Code relied on a value that a previous session saved, and that value may be out of date. You can refresh it.

If the message came from `claude plugin test`, start `claude` once, then run the test command again:

```bash
claude
claude plugin test
```

If it appeared as the refusal reason for a mod in a session's debug log, start Claude Code again. The message stating that Anthropic has turned installed mods off remotely is a different one, ending in `the rollout switch served off`.